**PreToolUse hook improvements in Claude Code 2.1.326**

PreToolUse hooks, which answer a tool call in Claude Code and can rewrite its input through `updatedInput`, received two improvements in version 2.1.326 (November 16, 2026). First, the handling of `updatedInput` got better when several hooks answered the same tool call, so the rewrite ran in more cases. Second, when such a hook exited with code 127, the error began stating that the hook's check may not have run.